**Giving an AI application access to documents, data, code, chat and calendars**

Suppose an AI application needs to open documents, query a database, manage code on GitHub, communicate with a team in Slack, or schedule events. Each of these needs can be met by a program that offers the capability over standardized protocol interfaces. The Model Context Protocol (MCP) calls such a program an MCP server, and file system, database, GitHub, Slack and calendar servers are the common examples that match those five needs.